A fish user can get shell completion for Claude API commands by redirecting a generated script into the fish completions directory:

```bash
ant @completion fish > ~/.config/fish/completions/ant.fish
```

Fish is one of four shells that the `ant` CLI ships completion scripts for. The others are bash, zsh and PowerShell, selected with `bash`, `zsh` and `pwsh`. In every case the shell name follows the `@completion` argument.